**Customer reports on Claude Managed Agents for Amazon Bedrock**

When Anthropic announced the public preview of Claude Managed Agents for Amazon Bedrock, it named Above Security, Ripple, Nomura Research Institute and KnowBe4 among the early access customers. Their work involved building and testing agents for complex, long-running jobs, including ones with approval steps. The announcement carried four customer statements, and the results below are the customers' own claims.

**Migrating a demanding agent.** One customer said: "We moved Discovery, one of our most demanding agents, onto Claude Managed Agents for Amazon Bedrock in a few days." It kept every tool it had already built on AWS and "matched its accuracy at 41% lower model cost with every session leaving a trail in AWS CloudTrail."

**Running in a closed network.** Another customer ran the platform inside IAM (Identity and Access Management) roles, VPC (virtual private cloud) endpoints and endpoint policies. In its evaluation, "agents ran in a closed VPC with no internet access, and asynchronous business workflows with human approval resumed correctly after waiting overnight."

**Ripple.** The company is integrating AI agents into its engineering workflows to accelerate software development while maintaining control over security and approvals. It reported going from initial testing to running scheduled release and post-deployment review agents "in a matter of days."

**KnowBe4.** In its account, Amazon Bedrock operates the agent loop, while the tools of its agents remain in KnowBe4's AWS account under the IAM, VPC and audit controls already in use. Early testing brought "measurable improvements to our software factory without building the orchestration ourselves."